**MCP tasks in existing claude.ai chats**

MCP tasks, the long jobs that a Model Context Protocol server runs itself, aren't present in every existing claude.ai chat. If a tool that works only as a task fails in a chat or in a Cowork session, try a new chat or session. If the tool fails in the new one too, run it from a Claude Code terminal session.